# Lab exercise: break and repair a Java SDK v3 client builder

This exercise uses the Anthropic Java SDK v3, which calls Claude API version `2026-10-21`.

**Step 1: set two credentials.**

```java
AnthropicClient client = AnthropicOkHttpClient.builder()
    .apiKey(apiKey)
    .authToken(authToken)
    .build();
```

`build()` throws an `IllegalStateException` that names the two settings. The same mistake appears earlier in the C# SDK v13, where setting the second credential throws an `ArgumentException`. It appears later in the Go SDK v2, where `anthropic.NewClient` returns no error and each request fails instead.

**Step 2: keep `apiKey` and add `fromEnv()`.** Remove the `authToken` line, export `ANTHROPIC_AUTH_TOKEN`, and call `fromEnv()` first before `apiKey`, then after it. In both positions the key from code is the only credential, and nothing is taken from variables or from a profile on disk. In v2, a key or token found by `fromEnv()` could be sent as well, or instead.

**Step 3: leave only `fromEnv()` and blank the key.** With `ANTHROPIC_API_KEY` empty, v3 regards it as unset and uses the exported token, whereas v2 used the empty value as the key. The system properties `anthropic.apiKey` and `anthropic.authToken` count as the environment, and an empty one is also unset.

**Step 4: serve a gateway.** Suppose a gateway in front of the Claude API wants a token while the API wants the key. Write both headers by hand:

```java
AnthropicClient client = AnthropicOkHttpClient.builder()
    .putHeader("Authorization", "Bearer " + gatewayToken)
    .putHeader("X-Api-Key", apiKey)
    .build();
```

The gateway has to strip `Authorization` before forwarding, because the Claude API expects one credential for each request.